The tool runner is a Claude SDK feature that runs a developer's tools and sends their results back to Claude automatically. Without it, the application reads each `tool_use` block (Claude's request to call a tool), executes the operation, and returns a `tool_result` block in another request. The tool runner lets the developer skip writing that round trip.